The `badge_issued_at` timestamp on a Claude Academy enrollment, a member's record in one course, shows if the member received that course's badge and at what time, for instance `2026-10-08T18:04:10Z`. Its spelling varies by SDK: C# and Go use `BadgeIssuedAt`, Java uses `badgeIssuedAt()`, and PHP uses `badgeIssuedAt`. Use `status.type` rather than this field to judge completion. The Admin API returns enrollments to Claude Enterprise organizations only, and not when HIPAA readiness is enabled.